The ITU-R BT.601 conversion is the formula that the Zoom Video SDK raw capture example, in the Zoom plugin of anthropics/knowledge-work-plugins, uses to turn a pixel's Y, U and V values into red, green and blue with integer arithmetic. It offsets Y by 16 and U and V by 128, applies fixed coefficients with a right shift by 8, and clamps each result to [0, 255].

```cpp
int C = Y - 16;
int D = U - 128;
int E = V - 128;
int R = (298 * C + 409 * E + 128) >> 8;
int G = (298 * C - 100 * D - 208 * E + 128) >> 8;
int B = (298 * C + 516 * D + 128) >> 8;
R = (R < 0) ? 0 : (R > 255) ? 255 : R;
G = (G < 0) ? 0 : (G > 255) ? 255 : G;
B = (B < 0) ? 0 : (B > 255) ? 255 : B;
```